No error appears in the logs of a museum audio-guide scriptwriter, yet requests that Claude Fable 5.2 declines still come back unanswered. The Go developer configured the client with a `vertex.With...` option and attached the hand-off to a second model on just the one call that tends to be refused.

The hand-off is the Claude Go SDK's client-side refusal fallback middleware, `betafallback.BetaRefusalFallbackMiddleware` from `lib/betafallback`, and its placement is the problem. When a `bedrock.With...` or `vertex.With...` option is in use, the middleware has to be passed to `anthropic.NewClient` ahead of that option:

```go
client := anthropic.NewClient(
    option.WithMiddleware(betafallback.BetaRefusalFallbackMiddleware(...)), // first
    // vertex.With... or bedrock.With... option goes here, after the middleware
)
```

The `...` stands for the middleware's arguments. Two placements fail: after the platform option, and on a single call. In both cases the middleware silently does nothing, which explains the clean logs.